The last-changed time on an RBAC Group's Claude Code managed settings can move even when the settings themselves were left alone. A group's position in the order shifts any time the count of groups ahead of it differs from before, and a position change counts alongside a settings change. The RFC 3339 timestamp that reflects both is `updated_at`, on the `BetaClaudeCodeRBACGroupManagedSettings` object of the Claude Code Managed Settings API, a Claude API beta restricted to Claude Enterprise organizations.